Two MCP servers sharing one name are not allowed on an agent in the Claude Managed Agents beta, and neither is a twenty-first server. Unique names and a cap of 20 are the limits on the `mcp_servers` array of a CreateAgent body, where an entry looks like `{"type": "url", "name": "github", "url": "https://api.githubcopilot.com/mcp/"}`. The neighboring arrays are roomier. An agent can have up to 256 entries under `tools` and up to 500 under `skills`.